# How to pause Excel calculation while Claude for M365 rewrites formulas

Excel recalculates dependent formulas after every change. When Claude for M365, which works inside Excel through a Claude pane, makes large formula changes, pause recalculation until it is done.

1. **Switch to manual.** On the Formulas tab, select Calculation Options, Manual.
2. **Make the request.** Claude writes the formulas without a recalculation after each one.
3. **Press F9 when Claude is done.** In Manual mode, formula results stay out of date until you press F9.
4. **Have the results checked.** Ask Claude to verify the formulas after the recalculation.
5. **Restore the setting.** Select Calculation Options, Automatic.

## Pick the right option in step 1

The option named Automatic except for Data Tables does not give you this pause. It skips data tables and nothing else, so ordinary formulas still recalculate after every change Claude makes. Manual is the option to select.

## Know how far Manual reaches

The scope of the setting depends on where you run Excel.

| Platform | Manual calculation applies to |
| - | - |
| Excel on the desktop | Every open workbook |
| Excel on the web | The current workbook only |

On the desktop, a second workbook that you have open is also in Manual mode until you complete step 5, and its formula results stay out of date in the same way.

Saving is an exception to the pause. In Manual mode, saving can recalculate the workbook.